Masking one phrase in a prompt and letting the rest continue to Claude isn't something a Claude Enterprise organization's AI security server can do through its response. The server either lets the request proceed or stops it from reaching the model, with no option to redact or rewrite the text. A design that needs a sanitized prompt passed onward therefore doesn't fit Inference hooks, whose verdicts are limited to `allow` and `deny`.